**Q: How should I title commits and PRs for Anthropic's TypeScript SDK, and how do I flag that my change breaks something?**

In anthropics/anthropic-sdk-typescript, commit subjects and PR titles follow Conventional Commits. The `CLAUDE.md` contributor guide gives `feat(scope):`, `fix(scope):`, `chore` and `docs` as examples of the form.

The breaking marker is not one a regular contributor adds. A `!` or a `BREAKING CHANGE:` footer marks the release as breaking, which means a major version, or a minor one when the version is below 1.0. The guide says only a maintainer adds either marker. What you can do is call out behavior changes and breaks in hand-written API in the PR description, as the guide asks.